A professor has set up the legal-clinic plugin from Anthropic's anthropics/claude-for-legal repository for a family law clinic. He wants to know whether the updates his students generate will respect the choices he made about review, reading level and jurisdiction.

The plugin's `status` skill tells Claude to begin by loading the clinic's configuration file:

```
~/.claude/plugins/config/claude-for-legal/legal-clinic/CLAUDE.md
```

That file supplies three things: the supervision style, the plain-language standards and the jurisdiction. Next, Claude is to read the case notes, which provide the facts. It then generates the summary for the audience the student specified (`client`, `internal` or `court`). The last step is supervision routing by audience, where client-facing and court-ready drafts usually flag. His settings are therefore read before any drafting starts, and they determine how the finished draft is routed.